Whenever his imaging project hits a wall, a neuroscience postdoc waits to catch his advisor in the corridor for five minutes of advice, then goes with his gut. He is now torn between a safe follow-up study and a bolder direction that may fail.

Claude's Scientific Problem Selection skill is built to collaborate on decisions like this one. It works with scientists as they identify new problems, assess the likelihood of success versus the potential impact of research directions, and strategically pivot when projects hit roadblocks. The aim is that researchers need not rely solely on intuition or ad hoc mentorship. With the skill added to Claude.ai or Claude Code, the postdoc can describe both directions and weigh each one's chance of working against how much it would matter, then consider how to pivot the stalled project.